A document-signing vendor tells Bruno, a developer at a real estate firm, that its login server accepts signed tokens valid for three minutes at most, and that each must name a user and a permission. His Claude Tag setup specifies none of this.

His credential is a Claude Tag Bundle credential of type `oauth2_jwt_bearer`, in which Claude Tag gets an access token with a signed JWT. The beta Claude API endpoint `POST /v1/organizations/claude_tag/bundles/{bundle_id}/credentials` takes three optional `auth` fields for such demands. `jwt_lifetime_seconds` sets how long each JWT is valid, from 1 to 3,600 seconds, and defaults to 300, which exceeds the vendor's limit. `scope` sets the JWT's `scope` claim and `subject` sets its `sub` claim. Null sends none for either.

Bruno includes these beside the required `audience`, `issuer`, `private_key` and `token_endpoint`:

```json
"jwt_lifetime_seconds": 180,
"scope": "signature",
"subject": "agent-42"
```